Your own firewall is where the traffic limits of a self-hosted sandbox in Claude Managed Agents (beta) are set, standing in for the network limits that cloud environments offer. It misses two things. MCP servers that the agent declares are not limited by it, so review them along with any that your application sets for a session. The web tools escape it as well, because they run on Anthropic's servers; restrict those with their domain lists.